A newsroom has a cURL script that asks Claude for headline ideas through the Messages API, and it now has to send the same prompts through Google Cloud. The developer wonders how much of the JSON must be rewritten.

Very little changes, since a request to Claude Models on Google Cloud (Google managed) is nearly identical to a Messages API request. The two main differences concern how the model is named and how the version is passed. The model is named by the Agent Platform endpoint URL, so the `model` field comes out of the cURL body. The version travels in the body as `anthropic_version`. A converted body looks like this:

```json
{
  "anthropic_version": "vertex-2023-10-16",
  "max_tokens": 1024,
  "messages": [
    {"role": "user", "content": "Suggest a headline for a story about a new bridge."}
  ]
}
```